An instructor teaching a web development course has a working video-call lesson built on an npm package. Some students prefer a single HTML file, and he wonders whether he must teach them a different joining procedure.

He does not. In the Zoom plugin's session join pattern example (anthropics/knowledge-work-plugins), the CDN version of the Zoom Video SDK, loaded by script tag, follows the same sequence as the NPM version: initialize, join, then get the media stream.

```javascript
async function init() {
  await client.init('en-US', 'Global', { patchJsMedia: true });
  await client.join('topic', 'JWT', 'User');
  stream = client.getMediaStream();

  // Set up events and start media
  // ... (same as NPM version)
}
```

The strings `'topic'`, `'JWT'` and `'User'` are placeholders for the session name, the server-generated token and the display name. After the stream is obtained, event setup and media start match the NPM code.